**Keeping test output and logs out of the main conversation**

Test runs, fetched documentation, and log processing can take up significant context in Claude Code. To stop that bulk from landing in your main conversation, delegate the operation so the long output stays elsewhere and just a summary returns. Subagents are the feature that does this. Their own requests count toward usage all the same, and two options bring that cost down: assign a smaller model to a particular subagent, or run all subagents on a single model.